Homeowners using a smart-home assistant should see a notice when Claude writes over an existing automation file instead of making a new one. The developer lists the folder before each step to detect this.

The code execution tool already reports it. Its `text_editor_code_execution` sub-tool returns a distinct result type for each operation, and the create result says whether the file already existed:

```json
{
  "type": "text_editor_code_execution_create_result",
  "is_file_update": false
}
```

The other two operations have their own fields:

* **View:** `text_editor_code_execution_view_result` carries `file_type`, `content`, `num_lines`, `start_line` and `total_lines`.
* **Edit:** `text_editor_code_execution_str_replace_result` carries `old_start`, `old_lines`, `new_start`, `new_lines` and `lines`, which is in diff format.

The app switches on the result's `type`, shows the notice when `is_file_update` is true, and can display `lines` to show what an edit changed.